**Code review: a Python summary of the legacy Claude API cost report**

The function under review totals spending from `GET /v1/organizations/cost_report`. `fetch` is the team's own helper, which sends the given query parameters and returns the parsed JSON.

```python
def summarize(fetch):
    report = fetch({"starting_at": "2025-08-01T00:00:00Z",
                    "group_by[]": "workspace_id"})
    dollars = {}
    for bucket in report["data"]:
        item = bucket["results"][0]
        if item["workspace_id"] is None:
            continue
        ws = item["workspace_id"]
        dollars[ws] = dollars.get(ws, 0) + float(item["amount"])
    return dollars
```

**Units.** `amount` is a decimal string in the lowest currency units, such as cents. `"123.45"` in `"USD"` represents $1.23, so this code overstates spending a hundredfold. `currency` is currently always `"USD"`.

**Empty days.** `data` has one bucket per interval, oldest first, including intervals with no costs. Those have an empty `results` list, so `results[0]` raises an `IndexError`. It also ignores every item after the first.

**Dropped costs.** `workspace_id` is `null` when a request doesn't group by workspace, and also for the default workspace. This request does group by workspace, so the `continue` discards the default workspace's spending.

**One page only.** The function never checks `has_more`. While that is true, the opaque `next_page` cursor has to go into the `page` parameter of the next request. `next_page` is `null` once `has_more` is false.

The revised version:

```python
from decimal import Decimal

def summarize(fetch):
    params = {"starting_at": "2025-08-01T00:00:00Z",
              "group_by[]": "workspace_id"}
    dollars = {}
    while True:
        report = fetch(params)
        for bucket in report["data"]:
            for item in bucket["results"]:
                ws = item["workspace_id"] or "default"
                dollars[ws] = dollars.get(ws, 0) + Decimal(item["amount"]) / 100
        if not report["has_more"]:
            return dollars
        params["page"] = report["next_page"]
```

The label `"default"` is the team's own name for the `null` case.